**Why does Binder Gauntlet want structural details for each liability motif? A count of NG sites seems like enough to me.**

A count hides where each site sits, and location changes the risk. The developability reference of Anthropic's Binder Gauntlet skill says that an NG (the highest-risk Asn deamidation motif) in a buried helix core and an NG in an exposed interface loop are different risks, and it tells Claude to say which applies. Four things are recorded for every chemical-liability hit: the position, the relative solvent-accessible surface area (SASA) from freesasa on the monomer model, the secondary structure from DSSP, and whether the hit lies in the designed interface. Interface membership means any heavy atom within 4–5 Å of the target in the complex model.